**A coworker described MCP as "transport agnostic." What does that mean in plain terms?**

It means the Model Context Protocol (MCP) isn't tied to one way of carrying messages. The MCP client, which is your application's bridge to MCP servers, and the MCP server, which provides the tools, can communicate over different protocols depending on how you have set things up. One setup might run both on a single machine and use standard input/output. Another might connect a client to an MCP server for GitHub over WebSockets or HTTP. This flexibility is one of MCP's key strengths.